**A Claude plugin you can use but not edit**

If a plugin shows up among your plugins in Claude, along with a notice in claude.ai that a colleague gave it to you, your control over it is limited to viewing it, using it, and switching it on or off. Its contents are closed to your edits, and it remains listed for as long as the colleague continues to share it. This is how a plugin behaves for recipients of **Share** on Team and Enterprise plans.